For headless hosts that run Claude Code unattended, release 2.1.259 introduced a way to deny automatically whatever would otherwise prompt. The permission mode in effect, auto mode included, continues to make its decisions. The option is `--permission-prompts none`. For getting a plugin validation report in machine-readable form, that release gave `claude plugin validate` a `--json` flag.